Priya maintains a billing service and keeps typing file paths by hand when she asks Claude about a function. She often misspells the folder name, and she still has to describe which part of the file she means.

The Claude Code VS Code extension has a command for this, Insert @-Mention Reference. It inserts a reference to the current file and the current selection into her prompt. Priya highlights the function in the editor and presses `Option+K` on her Mac; on Windows or Linux, the shortcut is `Alt+K`. Then she writes her question around the reference.

The command requires the editor to be focused. If her cursor is already in Claude's prompt box, she has to move focus back to the code first, for example with the Focus Input command (`Cmd+Esc` on Mac), which toggles focus between the editor and Claude.